**Tokens by cost code: different query language, or what?**

Same parameters, different endpoint. The Usage and Cost Analytics API has a usage endpoint alongside its cost endpoint, and it takes the parameters that you already send for cost: the `starting_at` and `ending_at` dates, and group-by values such as `claude_project_id` or `tags.claude_project[cost_code]`, where `cost_code` stands for your own project tag key. The range can be up to 31 days. What changes is the row shape, because each row carries `usage` where a cost row carries `cost` (`Usage` and `Cost` in the C# and Go SDKs). Update whatever reads the rows accordingly. Grouping by claude.ai project or project tag is in beta, and only Claude Enterprise organizations with access to project tags can use it.